When a script runs in the background, its events can be streamed in Claude Code by a tool dedicated to that purpose. The April 9, 2026 release, Claude Code 2.1.98, listed this tool among its additions and described it as being for streaming events from background scripts. The name of the tool is Monitor.